A solo developer prototypes a photo-library organizer that lets Claude move and rename files. For convenience, it runs on her laptop under her administrator account, and she is about to ship it to a server the same way.

That setup needs changing first. Claude's bash tool (`bash_20250124`) is a client tool: Claude doesn't run commands itself, and the application runs whatever command Claude requests. Every command must be treated as untrusted input.

Run the bash session in an isolated environment, such as a container or a virtual machine. Inside it, use the least-privileged user that can do the work. For the organizer, that means an account able to handle the photo folder, not an administrator.

A check on command text doesn't replace this. A simple allowlist validator is a tripwire for obvious mistakes and can miss cases like `cat data.txt|grep x`, where an operator is glued to a word. Isolation is the real control.